**If no research platform was read, surely the prep doc flags that research is missing and adds a to-do to find some?**

It does the opposite. The Claude for Financial Advisors pre-meeting template says that when the research platform (its source 9) was not read, the whole research block is omitted and nothing about research is written anywhere in the document. No line says that research is missing, and the Action Items table carries no item to find, source or add research. A topic that the advisor named is still covered: it becomes an ordinary talking point, drawn from the household's own sources.